**Which Claude Code connections time out on missing headers by deadline**

An HTTPS proxy and a gateway differ for one Claude Code timer. Reaching the Anthropic API directly or Claude Platform on AWS through a proxy leaves it active, while sending either through a gateway with `ANTHROPIC_BASE_URL` or `ANTHROPIC_AWS_BASE_URL` takes it out of play. Amazon Bedrock users get it only by setting `CLAUDE_ENABLE_BYTE_WATCHDOG_BEDROCK=1`, and a Claude apps gateway session must opt in as well. On Microsoft Foundry and Google Cloud's Agent Platform it never runs. This timer, which aborts a request lacking response headers, is the first-byte deadline.